**Putting diagnostics in a known file**

Kenji supports developers at a small agency. When someone reports a Claude Code glitch, he wants the diagnostic log at one exact path that he can ask them to attach to the ticket, with as little typing as possible.

The Claude Code CLI flag `--debug-file <path>` writes debug logs to a specific file path:

```bash
claude --debug-file /tmp/claude-debug.log
```

Nobody needs to add `--debug` alongside it, because `--debug-file` implicitly enables debug mode. The flag also takes precedence over `CLAUDE_CODE_DEBUG_LOGS_DIR`. That matters for Kenji, since some of his colleagues have that variable set on their machines. Whether or not it is set, the command above sends the logs to `/tmp/claude-debug.log`, so the same one-line instruction works for the whole team.